A biotech lab upgraded a classic project to the new projects experience, and later its developer removed the new project with the Compliance API. A researcher now reports that an old chat is still there but will not accept messages.

The upgrade explains it. Chats in a classic project can continue in sessions in the cloud, and upgrading moves most of the owner's sessions in that project to the new one. Delete project can then delete some of those sessions.

A chat that loses its session is not removed. Get chat messages continues to return its messages, though the chat can stop taking new ones and can lose content that only its session held. If the lab's Claude Enterprise organization no longer wants the chat, the developer removes it separately with Delete chat:

```
DELETE /v1/compliance/apps/chats/{claude_chat_id}
```